Last week Hye-jin checked her department's plugin repository and skimmed the results in her terminal. Today her manager asks for the list of plugins that would have been skipped, and she goes looking for an ID to fetch the result again. There is none.

Validate Plugin Marketplace Repository, the Plugins API endpoint at `POST /v1/organizations/plugin_marketplaces/validate_repository` for Claude Enterprise organizations, returns a `PluginMarketplaceValidationReport`. That object is a report, not a stored object, so nothing in it can be retrieved afterwards. The call also leaves no entry on the Compliance API activity feed, so that feed holds no trace of last week's run.

Hye-jin can run the validation again and get a fresh report. To keep results for later, she writes the response body to a file when it arrives.